**`/mnt/memory/` in the Managed Agents sandbox**

`/mnt/memory/` is the parent directory under which Claude Managed Agents mounts each memory store attached to a session. Memory stores are a beta feature for text documents that persist across sessions. Every store gets its own directory, named with a filesystem-safe slug of its display name: the name is lowercased, and each run of non-alphanumeric characters becomes a single hyphen. A store named "Demo Memory" therefore mounts at `/mnt/memory/demo-memory/`. Amazon Bedrock differs, because there the agent reaches a store through memory tools that the service runs, with no mounted directory.